**Q: Computer science is on the list of eligible fields, so my machine learning lab can get the discounted Claude Team plan for scientists, right?**

The field is eligible, but the discounted places for it had run out. Anthropic's page for the Claude Team plan for scientists noted that promotional pricing had reached capacity for labs in Computer Science, AI/ML, Data Science and Informatics, and Software, Computer and Electrical Engineering. A machine learning lab falls under AI/ML, so the notice applied to it. Anthropic encouraged labs in those fields to check back soon, saying it was continuing to make updates to the program. The promotional pricing in question is free Standard seats and $15 per month Premium seats for verified research groups.